To stop a standing behavior of the Claude on-call agent in an oncall-kit channel, any member can post `@Claude disable the {{routine name}}`, filling in the job's name. There are two ways to find out which jobs are running: ask `@Claude what routines are set up in this channel?`, or open the Slack channel canvas and read the pinned list headed "Standing work in this channel". The kit's `ONBOARD.md` calls these scheduled jobs routines.